**Decision Guide: Search, Find or Generate with BioRender in Claude**

BioRender's connector in the Claude marketplace supports three kinds of request from inside Claude. The right one depends on whether the figure a person needs already exists.

**The figure may exist as a template.** BioRender maintains a library of scientific templates, and the connector can search it. A researcher who wants to start from an existing design would ask Claude to search that library.

**The figure is among the user's own files.** The connector also finds a user's files, which suits someone returning to earlier work.

**The figure does not exist yet.** For this case the connector generates a custom figure with AI. The marketplace listing calls such output "custom first-draft figures," so a user should treat the result as a draft.

All three routes come from one connector, which gives Claude six tools (named operations that Claude can use). Two have standalone names: `search-biorender` and `render-figure`. The other four share a common prefix: `custom-figure-create-session`, `custom-figure-get-session`, `custom-figure-get-preview-job` and `custom-figure-confirm-preview`.

The choice of route does not change where the output goes. Whether a request yields search results or a preview, it shows up in the conversation with Claude, and each item links to BioRender for opening and further editing.